A custom verifier, written and maintained in place of `axt-verify`, has to track leaf versions of the Access Transparency transparency log (beta, Compliance API) on its own. A leaf version is a fixed set of required and optional event fields. For each new one, your code needs two things before your organization's log starts writing it: the version's fields, and the rule that decides which entries to rebuild for a served event.